`src/lib/models.ts` holds the list of models offered by the model picker in the road trip planner quickstart, a Claude Managed Agents demo in anthropics/claude-quickstarts. The picker adds a `model` override to a new session so that the stored agent runs on a different model. Before the override reaches `sessions.create`, it is checked against this list, which means a caller cannot run the agent on a model the app did not offer. The README counts this among three protections that must stay in any fork.